Prompts and responses can appear in two forms in a customer-owned bucket under Enterprise Frontier Safeguards (EFS, in beta). One form, Sealed Safety Data, is encrypted in Anthropic's format and also includes model reasoning. The other is a readable copy of a prompt and response, provided so that your team can read the exchange. EFS names that readable copy a Transcript.